**`"blocked"` in a `toolPolicy`**

`"blocked"` is one of three `toolPolicy` values, alongside `"allow"` and `"ask"`, that a `managedMcpServers` entry accepts in Claude Desktop on 3P (third-party deployments). It removes the tool from Claude's session. In connector settings, the user sees the tool shown as blocked by their organization. The tool is named as the server lists it, and the name below is a placeholder.

```json
"toolPolicy": { "example_tool": "blocked" }
```